# Design note: one reporting client for Console and Enterprise organizations

Our reporting tool reads the Usage and Cost Analytics API (beta, Claude Platform), where the same endpoints, parameters, and response fields serve both Claude Console and Claude Enterprise organizations. The dimensions, meaning the attributes that results can be grouped by, fall into three classes, and the client treats each differently.

**Universal dimensions.** `model` and `actor` apply to every organization, so the default report uses them.

**Dimensions that degrade silently.** `api_key_id` is for Claude Console organizations only, and `slack_channel_id` is for Claude Enterprise organizations only. In the other organization type such a dimension is `null` on all rows and its filter matches nothing. The client hides these options where they don't apply.

**Dimensions that fail the request.** The client gates these before sending:

- `rbac_group_id` errors if the organization has no access to teams.
- `organization_id` and its `organization_ids[]` filter error unless the caller is a parent organization's key.
- `claude_project_id` and project tags give a `400` when grouped or filtered, unless the organization is on Claude Enterprise with access to project tags. Parent organization keys have their own rules here. Including chat and session tags falls under the project tag rules too.

**Reading `null`.** The parser can't assign a single meaning to an empty dimension. It may be `null` because it wasn't listed in `group_by[]`, because it doesn't apply to the organization, or because the row has no value for it, as with `model` on code execution usage. The client therefore stores the requested grouping next to each result.

**Picker limit.** `group_by[]` takes up to five dimensions, and the interface enforces that cap.